**Winner timed three times, baseline timed once**

A faster configuration of a Claude API app has been through the whole eval three times, while the starting configuration it is measured against ran only once. The comparison is incomplete, and the baseline owes two more complete runs. In a latency-focused eval hill-climb, both sides of the final comparison, the kept configuration and its baseline, fall under the noise rule of three full passes each.